Version 0.2.3 of ClaudeForFoundationModels, kept in the anthropics/ClaudeForFoundationModels repository, came out on 2026-10-07. It had one listed feature, the addition of the model `claude-haiku-5-5`. In the project's history it sits between 0.2.2, which added `claude-sonnet-5-5` on 2026-09-28, and 0.2.4, which added Opus 5.6, Sonnet 5.6 and Fable 5.2 on 2026-12-21.